A bookkeeper for a cabinet-making shop dreads supplier bills that show up with no record of what was ordered. Anthropic's small-business plugin splits this work between two skills. The inventory-planner skill owns the approved purchase order (PO) document and keeps it. The `ap-processor` skill reads POs but does not create them.

With QuickBooks or NetSuite connected, inventory-planner has Claude hand `ap-processor` a coded memo for each PO. The memo carries the vendor, the PO number, the total, the expected date, and the account, class and job. The purpose is that the bill three-way-matches against a real record when it arrives. For the cabinet shop, an approved order for hinges would produce such a memo, provided one of those two systems is connected, and the supplier's later bill would have an entry to match against.